**Opening the wrong row on Windows**

Arjun, a QA tester on a Windows laptop, opens one of his unattended Claude Code jobs, sees at once that it is the wrong one, and hits the left arrow to back out. He stays in the conversation, and this text appears:

```text
Ambiguous ←, press again to detach
```

He had attached to a background session, meaning he entered its full conversation from agent view, the research-preview screen opened with `claude agents`. Detaching leaves that conversation again. Claude Code v2.1.218 introduced this message on Windows: a `←` pressed within about half a second of attaching showed it and detached only on the second press. The behavior was specific to Windows and to that brief moment after attaching. Arjun's keyboard is fine, and pressing `←` once more detaches him from the session.